**Migration brief: replacing a scripted support bot with Claude**

Consider an insurer whose chatbot matches customer messages against hand-written phrasings and returns canned replies. Nights and weekends go to a small human shift, and busy periods mean temporary hires. Three parts of the operation change when Claude takes over portions of this support.

*Phrase lists.* The old bot fails whenever a customer words something unexpectedly or asks a broad question. Claude covers a wide range of topics and inquiries without scripted responses and without extensive programming of permutations of user utterances. Anthropic's customer support guide counts this as a reason to choose Claude over other large language models (LLMs) when queries are often complex and open-ended. A second reason applies to teams that prioritize natural, nuanced conversation: the guide says that Claude's language understanding allows context-aware conversations that feel more human-like than chats with other LLMs.

*Shift planning.* Keeping people on duty continuously can be costly and challenging. Claude provides support 24/7 without fatigue, and it handles sudden increases in query volume during peak periods without the insurer hiring and training more staff. Both pressures are indicators for automating portions of the support process.

*Specification work.* Planning is still required once the phrase lists are gone. A single support chat wraps together question answering, information retrieval and acting on requests, so the team should list every task Claude must be able to perform before building. For car insurance, these tasks group into greeting and general guidance, product information, conversation management and quote generation. With that list, the team can prompt and evaluate Claude on each task and see the range of interactions its test cases must account for.